**A long agent task that must stay under $25**

Before launching an open-ended job such as a large code review, a developer may want a firm ceiling on cost. The Claude Managed Agents beta offers a hard cap measured against list-priced spend, in US dollars only (`USD`). It must be decided up front, because a session created without a cap can never gain one. The setting is the optional `budget` field of CreateSession, with the amount in cents:

```json
"budget": { "type": "limit", "max_list_cost": { "amount": "2500", "currency": "USD" } }
```